A game studio's backend is written in neither Python nor TypeScript, and the team wants players to search quest descriptions by meaning. They considered adding a Python sidecar just to produce vectors. Plain HTTP is enough.

Anthropic does not offer an embedding model, and Voyage AI by MongoDB is one provider of embeddings, the numeric text representations behind semantic search. Its models are reachable through the Atlas Embedding and Reranking API at `https://ai.mongodb.com/v1/embeddings`. The request carries two headers, `Content-Type: application/json` and `Authorization: Bearer $VOYAGE_API_KEY`, where the variable holds a model API key from MongoDB Atlas.

```bash
curl https://ai.mongodb.com/v1/embeddings \
  -H "Content-Type: application/json" \
  -H "Authorization: Bearer $VOYAGE_API_KEY" \
  -d '{
    "input": ["Sample text 1", "Sample text 2"],
    "model": "voyage-4",
    "input_type": "document"
  }'
```

In the JSON body, `input` lists the strings, `model` names the embedding model, and `input_type` labels them as documents.